**Where does the `tool_use_id` come from? I was about to put the tool's name there.**

Use the ID of the call itself. Each tool call block in `resp.Content` has a `block.ID`, and that value is the `tool_use_id` that your result must carry. The Claude Go SDK (`github.com/anthropics/anthropic-sdk-go/v2`) provides `anthropic.NewToolResultBlock(toolUseID, content, isError)`, which builds the `tool_result` block (your tool's output going back to the model) and returns it as a `ContentBlockParamUnion`. The second argument is the output, and the third is the error flag, which is `false` for a successful run.

```go
result := fmt.Sprintf("%d", in.A+in.B)
toolResults = append(toolResults,
    anthropic.NewToolResultBlock(block.ID, result, false))
```